Claude can add photos to a travel itinerary it creates when the user asks for them. A suitable instruction is: "Include small thumbnail images at key locations with links to photo galleries." The prompt covers two elements, namely compact pictures placed at the important stops and links that lead to galleries where more images of each place can be browsed.